The Code sandbox is the only thing that confines a Code session's shell commands in Claude Desktop on third-party (3P). Where it applies, shell commands can't change most files outside the `allowedWorkspaceFolders` roots. They can still read files outside those roots, except in the locations that `blockReadsOutsideWorkingDirectories` hides if it is set. The sandbox does not apply on Windows devices or on hosts without the sandbox dependencies. There, the allowlist does not confine shell commands, `blockReadsOutsideWorkingDirectories` hides no files from them, and only some commands need approval.